Which content block just finished? In a Claude API response streamed as Server-Sent Events (SSE), the closing event of a block holds two fields only, as in `{"type":"content_block_stop","index":0}`, so the number is what points back to the block. The same number is present when the block starts and in its deltas:

```
data: {"type":"content_block_start","index":0,"content_block":{"type":"text","text":""}}
data: {"type":"content_block_delta","index":0,"delta":{"type":"text_delta","text":"Hello"}}
```

These are the `data:` lines of the two events. For the one text block of a simple reply the number is `0`, and the field is called `index`.